An orchard cooperative runs a harvest-forecasting job in which several agents share one session, and it came close to its spending limit. The developer wants to know how spending climbed and which part of the work was expensive, without adding up token counts by hand.

In the Console session viewer for Claude Managed Agents (Developers and Admins only), pressing `d` toggles the Inspector side panel. It has five tabs: Session, Events, Tools, Resources and Threads. Two of them show cost.

**Session** charts cumulative cost against the budget, next to the session's details and metadata. A budget's amount is in cents, so "500" means $5. **Threads** gives cost per thread, which shows which line of work in the multiagent session spent the most. The viewer is in the Console sidebar under **Managed Agents**, then **Sessions**.